Copying Jira tickets into the terminal is unnecessary once Claude Code can read your issue tracker itself. Claude can then find the top-priority issue assigned to you and go on to fix it within one conversation. The link is made through MCP connectors, which connect Claude to tools such as GitHub, Jira, Linear or another tracker, and it takes a single config file at the project root named `.mcp.json`.